Claude Platform OAuth is prerelease software, classed as a Beta Service, and Linked billing for the Claude API is part of it. Its endpoints, parameters, and behavior can change during the beta, and it might not be suitable for production use. Anthropic provides it under the developer's agreement with Anthropic, such as the Commercial Terms of Service, and under the Service Specific Terms.